The `/plugin` command, run in a Claude Code terminal session, is the starting point for trying a plugin, which is a directory of components that Claude Code installs as one unit.

```
/plugin
```

Its **Discover** tab lists the plugins from your marketplaces, the catalogs that say where each plugin is fetched from. Choose one on that tab and install it.